Sometimes a Go developer building a STDIO-based Model Context Protocol (MCP) server wants the code itself to state that a message goes to stderr. Naming the stream in the call does that, and it leaves stdout to the JSON-RPC messages that would otherwise be corrupted. The `fmt` functions for the job take `os.Stderr` as their target: `fmt.Fprintf(os.Stderr, ...)` for formatted text, or the line-printing form shown here.

```go
fmt.Fprintln(os.Stderr, "Processing request")
```